**Q: With Resumable Messages on, my Claude API response stopped while Claude was mid-thought. I planned to send the partial reasoning back so it could carry on, but I can't find it. Where is it?**

It isn't in the response. When Resumable Messages is turned on, a `thinking` block that Claude hasn't finished is left out of the response's `content`. That unfinished block also has no signature, and it can't be sent back in a later request.

The only thing that continues the unfinished thinking is the Resumable Messages token. Write your resume logic around that token, and don't look in `content` for a partial `thinking` block to store or replay.